**Why a Claude Code hook's approval may not override a deny rule**

Suppose a permission deny rule in Claude Code refuses a tool call and a hook tries to approve it. The approval doesn't beat the rule unless a mod overrides the rule. (A mod is a plugin whose JavaScript function hooks run inside Claude Code's own process.) Within that limit, a hook on the `PermissionRequest` event chooses between two values, `"allow"` to grant the request and `"deny"` to refuse it, and places its choice in the `behavior` field of its `decision` object.